**Q: Claude Security API: what credential, and where do I get it?**

You need a personal access token, and you create it in Claude Security settings. That is the first step. Once you have the token, you can use the Claude Security API to pull findings (the vulnerabilities Claude reports in your repositories) into ticketing, vulnerability management, and reporting tools, and to resolve them from those tools. Don't confuse it with the auth token that you supply when adding a repository hosted on a Git provider such as GitLab or BitBucket, which gives Claude access to the code. Claude Security is a beta capability in Claude.ai for Claude Enterprise accounts.